How many AI tools can one company realistically put into internal use in a single year? A head of innovation drafting next year's plan wanted a real case to compare against. The digital bank N26 provides one in Anthropic's customer story. N26 began working with Claude in 2024. Within the first year it had integrated Claude into more than 15 internal applications, and its AI initiatives grew fivefold. Those deployments span the full customer service lifecycle, from a customer-facing virtual assistant to chargeback handling, claim letter processing and financial crime analysis. N26 pursued them while working toward a goal of 70% automation in targeted areas. The planner noted the start year, 2024, and the count, 15 or more, as the reference point.